`trigger_context` and `agent` on a deployment run show what triggered the attempt and which agent it involved. A deployment run is the record Claude Managed Agents (beta header `managed-agents-2026-04-01`) writes for each trigger attempt, and it also holds `deployment_id` and `created_at`:

```json
{
  "deployment_id": "depl_01xyz",
  "trigger_context": { "type": "schedule", "scheduled_at": "2026-05-09T00:00:00Z" },
  "agent": { "type": "agent", "id": "agent_01ghi789", "version": 3 },
  "created_at": "2026-05-09T00:00:01Z"
}
```

If the attempt is rejected because the environment is archived, `error.type` on the record is `environment_archived_error`.